Asking Claude for a summary is not the last call that needs a beta header. After a Claude API application receives a signed summary block of type `compaction` and starts sending it as conversation history, every request that carries the block still depends on the beta. Both the summarizing call and those follow-up turns must therefore send `compact-2026-09-04`, the header for on-demand compaction, which remains a beta feature.